**Streaming hangs or fails in the Claude Office add-in**

A streamed reply that stalls or fails in Claude for Excel, PowerPoint, Word, or Outlook may never be arriving at the add-in. When Claude for M365 connects through an LLM gateway, a proxy configuration can strip or buffer the connection that carries the stream. The IT team should confirm that the gateway forwards these connections intact, which means checking that it supports Server-Sent Events (SSE) pass-through.